Planning to keep an MCP tunnel running in Claude Enterprise means accounting for two kinds of constraint. One is time, since the credentials involved have lifetimes. The other is the set of maximums that apply to these tunnels. For the figures on both, an administrator turns to the Limits and credentials reference for Claude Enterprise MCP tunnels.